**PayPal connector report fields in month-end-prep**

The PayPal connector returns a Transaction History or Settlement report, according to the settlements reference of the month-end-prep skill in Anthropic's Small Business plugin. Its key fields include:

- `transaction_info.transaction_id`: the PayPal transaction ID
- `transaction_info.transaction_initiation_date`: when the transaction occurred
- `transaction_info.transaction_amount.value`: the gross amount, where positive means money in
- `transaction_info.fee_amount.value`: the PayPal fee, which is negative
- `payer_info.email_address`: the customer's email, useful for matching